**Why a refusal retry may need the whole conversation**

An application that holds a resumption token after a refusal, and whose conversation lives in a message thread, has to supply the entire conversation to reach another model. There are two ways to deliver it. The application can issue a new create request, or it can leave `thread` out of the request. This is the Claude API's rule for message threads in the Resumable Messages beta when `stop_details.resumption.type` is `available_on_other_model`.